**Q: Finance terms are so overloaded that one word can mean two things. What did Kepler see when it tested models on that?**

Kepler, a startup that builds verifiable AI for financial research, found that the handling of uncertainty was the clearest difference among the frontier models it benchmarked. When a term could have two different meanings, most models picked one and kept going. Claude stopped and asked the analyst to decide. "That behavior matters more than any benchmark score," said Kepler CEO Vinoo Ganesh. "One wrong assumption early in a financial analysis breaks everything downstream." Anthropic's April 30, 2026 article reports this without naming the benchmarked versions. It does say that Kepler's pipeline assigned the work of resolving ambiguity to Opus 4.7.